For Claude Haiku 5.5, client-side fallback handles streamed refusals differently across SDK languages. The beta middleware retries refused Messages API requests on models you list, but refusals from Haiku 5.5 come without a credit token. As a result:

- TypeScript, C#, Java, Ruby: no retry in a stream, ever.
- Python, Go, PHP: a retry happens only before any output.

Streaming code should therefore still check the stop reason.